A customer who holds their own key or bucket fixes a failure in their cloud account, but may not hear about it from Anthropic. When a key gets revoked or disabled, or a bucket doesn't pass its daily check, the email typically reaches the platform's organization. Passing the news along to that customer is therefore the job of the platform that provides Enterprise Frontier Safeguards (EFS).